**Replies that nobody asked for, and one that vanished**

Arjun's chat app receives results the user didn't trigger, because background tasks report in on their own. He started hiding those, and then a user's question went unanswered on screen.

In streaming input mode, the Python Agent SDK (0.2.137 or later) sets `origin` on each `ResultMessage` to the origin of the user message that triggered the turn. For your own prompt it is `None` or `{"kind": "human"}`. For a background-task notification, `origin["kind"]` is `"task-notification"`.

The field should not be used alone to suppress a result. A turn started by a task notification can also carry Claude's answer to a message sent while that turn was running tools, which is how Arjun's user lost a reply. He can label results by origin and still display them.

```python
def started_by_user(msg):  # msg is a ResultMessage
    return msg.origin is None or msg.origin["kind"] == "human"
```